A logistics software vendor is drawing up a launch calendar for its freight-quote assistant, where each shipping customer's organization will pay for its own Claude API requests. The project lead has added a row for waiting on Anthropic to approve the app. Finance then mentions that Anthropic sends the company invoices for its API usage.

That detail changes the plan. The vendor is building a Linked billing app, part of the Claude Platform OAuth beta, which customers link their organizations to so that requests can be billed to them. Ordinarily Anthropic reviews such an app when it is published. An organization with invoiced billing, meaning Anthropic invoices it for its API usage, is the exception: its app skips the review. The lead can remove the review row from the calendar. A vendor without invoiced billing would need to keep it.